To reconcile the runtime charge of a Claude Managed Agents (beta) session, you need the duration for which the session had one or more threads running, where overlap between concurrent threads counts only once. That duration is in the session's `usage` object:

```json
"usage": {
  "active_seconds": 342.5
}
```

A different question, how much active time the threads logged individually when summed, is answered by a field of the same name in the `stats` object. Pricing follows `usage.active_seconds`; the per-thread sum is `stats.active_seconds`.